`response.Container.ID` holds the id of the container attached to a Messages API response in the Anthropic Go SDK. When the response has no container, its value is `""`. Code that reuses a container with Agent Skills should therefore compare the field to the empty string and copy it into the next request only when it is set.

```go
if response.Container.ID != "" {
    next.Container.OfContainers.ID = anthropic.String(response.Container.ID)
}
```